# What auto mode's classifier costs in Claude Code

In Claude Code's auto mode, a classifier model reviews actions in place of the user. That review costs time and, depending on the account, usage.

**Latency.** Each of Claude Code's own classifier requests carries a portion of the transcript along with the action waiting to run, so one extra round-trip happens before execution. Your `/model` selection doesn't necessarily handle these requests, because they can run on a different model.

**Usage.** On Enterprise plans, Claude Code's own classifier requests count toward token usage. The same holds for accounts that use the Claude API, Claude Platform on AWS, Amazon Bedrock, Google Cloud's Agent Platform, or Microsoft Foundry. On Pro, Max, Ultra, and Team plans, some of the requests can count toward usage limits, and updating Claude Code to its latest version can reduce this.

**Network access from the sandbox.** When a sandboxed command names hosts, the classifier evaluates the command and those hosts together in a single review. As the command then opens connections, Claude Code compares them with the approved hosts and makes no further classifier call for that check.

**What the cost buys.** The `bypassPermissions` mode leaves most tool calls unreviewed, which means prompt injection or unintended actions can go unchecked. Auto mode is the recommended choice for someone who wants background safety checks together with far fewer permission prompts.